**The `chat:newline` keybinding action**

`chat:newline` is a keybinding action in Claude Code, introduced in version 2.1.47 on February 18, 2026. Its purpose is configurable multi-line input, meaning input that spans more than one line. The release notes tied the addition to the GitHub issue anthropics/claude-code#26075 and listed it among the features added in that version.